**Handoff note: what the key in our vault does for Claude**

You are inheriting an encryption key that Anthropic depends on, so read this before you touch it.

We use customer-managed encryption keys, or CMEK. The idea is that the key protecting data that Claude stores is one we created and hold in our own cloud account. Anthropic uses it to encrypt certain data at rest. The word "certain" matters. Our key doesn't cover everything, and the boundary is set by the product: Claude Platform and Claude Enterprise each define what the customer's key encrypts and what remains under Anthropic's own key. The product also determines which features switch off or work differently under CMEK, so check the coverage for the right product before answering anyone's question about it.

Three controls stay in our hands. We can rotate the key, we can audit its use, and we can take away Anthropic's access to it.

Two actions deserve particular care:

- **Disabling the key.** Anthropic loses the ability to decrypt the protected data within roughly an hour. Don't describe this as instant in any runbook, and don't count on a longer grace period either.
- **Deleting the key.** Whatever the key protected is gone for good, because Anthropic has no means of recovering it. A support request can't undo the deletion.

If a cleanup job or a colleague proposes removing "unused" keys, confirm first that this one is excluded.